**Long input, one turn, no response to effort**

A Claude task that reads a large input, answers in a single shot and scores about the same at different effort levels is priced mainly by the per-token rate of whichever tier serves it. In an eval-driven cost search over tiers and effort, the lower tiers are where such a workload is expected to land, after a fast series of downward steps, and repeats should be reserved for those bottom rows. The starting cell is not moved. Workloads with this profile form the exception class.